A farm-management app gives a Claude agent a soil-sample spreadsheet and collects the planting plans it writes. The developer's collection loop assumed that everything listed for the run was agent output, yet the original spreadsheet shows up among the results.

That is expected in Claude Managed Agents. A session-scoped file list includes the files you mounted into the session as well as the agent's output. In the Anthropic Java SDK, the fix is to check each entry's `downloadable()` value and skip those that cannot be downloaded:

```java
var page = client.beta().files().list(FileListParams.builder()
    .scopeId(session.id())
    .addBeta("managed-agents-2026-04-01")
    .build());
for (var entry : page.autoPager()) {
    if (!entry.downloadable().orElse(false)) continue;
    System.out.println(entry.id() + " " + entry.filename());
}
```

With `orElse(false)`, an entry that has no value is skipped too. Download code goes after the check.